**The Clinical Trial Protocol skill for Claude**

The Clinical Trial Protocol skill is a skill for Claude with its own guide, titled "How to use the Clinical Trial Protocol skill with Claude". Claude Academy's tutorial on the ClinicalTrials.gov connector recommends that guide as a related resource, placing the pointer right after its sample prompts for protocol design and endpoint benchmarking. The connector itself gives Claude access to the NIH/NLM registry of more than 500,000 clinical studies for searching trials, analyzing endpoints and supporting research operations.